When the risk lies in how a product looks, patents may not be the only exposure. The same facts may support a product-configuration claim under §43(a), which requires non-functionality (*TrafFix Devices, Inc. v. Marketing Displays, Inc.*, 532 U.S. 23 (2001)) and secondary meaning (*Wal-Mart Stores, Inc. v. Samara Bros., Inc.*, 529 U.S. 205 (2000)). That is the account given in Anthropic's claude-for-legal ip-legal plugin, whose freedom-to-operate skill, `fto-triage`, has Claude flag trade dress as a track running parallel to the patent triage.